The questions go in, but no answers show up in the chat thread. Ingrid, the on-call developer at a logistics firm, needs to know which code sends replies and where the project keeps its troubleshooting notes.

Her bot is built on the Slack × Claude Managed Agents quickstart (`managed-agents/slack` in anthropics/claude-quickstarts), which replies in-thread to Slack @mentions using an agent that Anthropic runs. The outbound code is `src/managed-agents-webhook.ts`, and it works in three stages:

```
beta.webhooks.unwrap → filter by metadata → chat.postMessage
```

The file handles each incoming webhook with `beta.webhooks.unwrap`, filters by metadata, and calls Slack's `chat.postMessage`. The session metadata holds `slack_channel` and `slack_thread_ts`, which are the only routing state.

For the notes, Ingrid opens `skill.md`. It holds the project's mental model, gotchas, setup checklist and debugging guidance.